**What will `claude plugin details` tell me, and can I trust the numbers exactly?**

*I'm new to writing Claude Code plugins and want to know what I get from this report before I build a review step around it.*

The report opens with the plugin's name, version, description and source. A component inventory follows, listing skills, agents, hooks, MCP servers and LSP servers. After that come the plugin's permissions, the projected always-on token cost (what the plugin adds to every session), and a rounded per-component table. The top of a report looks like this:

```text
formatter 1.0.0
  Description: Formats and lints code on save
  Source: formatter@my-marketplace
```

Treat the token counts as estimates. Claude Code prints that caveat in the output itself, and actual usage may differ from the projected figures.